**Q: After every event my boss wants numbers: who signed up, which talks drew a crowd, whether it was worth the money. What can Claude actually report on if we connect Blackthorn Forge MCP?**

The reporting tools in Blackthorn Forge MCP, Blackthorn's MCP server that lets Claude work with Salesforce event data, match those questions closely. Registration funnels and attendee status cover sign-ups, session popularity covers which talks drew people, and ROI (return on investment) covers whether the event paid off. The reporting group also includes dashboards, event metrics, pipeline/finance snapshots, email performance and donation reports. When your boss wants a file instead of an answer in chat, the same group of tools includes CSV export.